**Drug Trials and Device Trials Compared: Defining a Serious Adverse Event**

Anthropic's clinical-trial-protocol skill, in the anthropics/healthcare repository, supports both drugs (the Investigational New Drug, or IND, pathway) and medical devices (the Investigational Device Exemption, or IDE, pathway). Its NIH/FDA protocol template treats the serious adverse event (SAE) differently for the two.

| | Drug study under an IND | Device study |
|---|---|---|
| Regulatory SAE definition | 21 CFR 312.32 (a) | None in the device regulations |
| Author's task | Provide the SAE definition in use; example text is supplied | Develop a definition appropriate to the study |
| Term to know | Serious adverse event | Unanticipated adverse device effect, 21 CFR 812.3(s) |

**Drugs.** The template's example text calls an adverse event or suspected adverse reaction "serious" when either the investigator or the sponsor views it as resulting in death, a life-threatening adverse event, inpatient hospitalization or a prolonged existing hospitalization, a persistent or significant incapacity or substantial disruption of the ability to conduct normal life functions, or a congenital anomaly/birth defect. For studies under an IND, FDA regulations require reporting based on 21 CFR 312.32 (a) whichever adverse event or SAE definition the protocol itself states.

**Devices.** An investigator's own SAE definition could include an unanticipated adverse device effect, but the template warns that an SAE is broader than that concept. Under 21 CFR 812.3(s), such an effect is any serious adverse effect on health or safety, or any life-threatening problem or death, caused by or associated with a device, if it was not previously identified in nature, severity or degree of incidence in the investigational plan or application (including a supplementary plan or application). The term also takes in any other unanticipated serious problem associated with a device that relates to the rights, safety or welfare of subjects.